**After writing `quickstart.rb` for the Claude API, do I just launch it with `ruby quickstart.rb`? And where's the Gemfile supposed to come from?**

The Ruby quickstart for the Claude API is a Bundler project, so Bundler handles both the setup and the launch. Prepare the directory first:

```bash
mkdir claude-quickstart && cd claude-quickstart
bundle init
bundle add anthropic
```

`bundle init` starts the Bundler project, and `bundle add anthropic` adds the Anthropic Ruby SDK to it. The first line of `quickstart.rb` loads the SDK:

```ruby
require "anthropic"
```

Once the rest of the script is in place, start it through Bundler, with `bundle exec` in front of the command that you had in mind:

```bash
bundle exec ruby quickstart.rb
```

Before that run, either sign in with `ant auth login` or export `ANTHROPIC_API_KEY` in your shell.